**Claude Code as a modernization tool: Anthropic's framing**

Code modernization is the work of moving an aging codebase onto current technology without breaking what it does for the business. Anthropic's code modernization solution page on claude.com presents Claude Code for this work and calls it "the agentic modernization tool for enterprise legacy systems." According to Anthropic, Claude Code helps leading enterprises modernize legacy codebases by assisting with scalable migration while maintaining business logic integrity, meaning that the rules encoded in the old system survive the move.

Anthropic traces this role to three ingredients that Claude Code combines: AI code generation, deep codebase understanding and enterprise-grade security. Together, the company says, they transform how organizations approach code modernization.

The page then groups its claims under three headings.

*Agentic transformation.* Claude Code performs dependency mapping, which charts how the parts of a system rely on one another. It also helps with incremental refactoring strategies, in which code is restructured in stages. Anthropic adds that humans are kept in the loop during this work.

*Made for enterprise.* Claude Code is described as integrating with existing CI/CD (continuous integration and delivery) pipelines, version control systems and development workflows, while ensuring enterprise-grade security and compliance.

*Proven methodologies.* Anthropic says that proven approaches to modernization, refactoring and mitigating technical debt accelerate time-to-value. Technical debt is the accumulated cost of aging or expedient code, and time-to-value is how long a project takes to pay off. Ecosystem partners, in Anthropic's account, help provide comprehensive solutions that accelerate time-to-value further.